"We moved the agent's work into scripts, so the caps must have changed," guesses a developer of an auction-monitoring service. Her agent keeps one script open all evening to report every new bid, and users chat with it throughout.

In Claude Managed Agents, async tools (beta, header `managed-agents-2026-04-01`) change the value of only one limit: the time limit for a call that becomes an MCP Task. Every other value stays the same. What matters for her design is the span that gets counted. Limits on a script's output and on its calls' results count over the script's whole life, so many small bid reports add up. Limits on a turn keep counting across messages, because a turn lasts until no script is open unless a stop ends it.

Having the script print only meaningful changes makes its output allowance last longer.